**Q: A unit test asserts that the thinking string isn't blank, and it fails against Claude Opus 4.7. Adaptive thinking is on. SDK bug in Java?**

It isn't a bug. The `display` setting of the thinking config decides whether thinking text is returned, and its default is omitted on Fable 5/5.1/5.2, Mythos 5/5.1/5.2, Opus 4.7+ and Sonnet 5+. With display omitted, `t.thinking()` on a thinking block gives you empty text. Opt in by choosing `SUMMARIZED` when you build the config:

```java
.thinking(ThinkingConfigAdaptive.builder()
    .display(ThinkingConfigAdaptive.Display.SUMMARIZED)
    .build())
```

Then read the text from each `ContentBlock` in the response:

```java
block.thinking().ifPresent(t -> System.out.println("[thinking] " + t.thinking()));
```

Adaptive mode also lets Claude decide when to think, so a test shouldn't assume that every Opus 4.7 response includes a thinking block.